**Changing some project tags while keeping the rest in the Claude API**

To add, change or delete particular tags on a project without disturbing the others, a caller names only the keys it wants to affect. Values for unnamed keys are kept, because the changes are merged into the project's current tags. Among the Claude API's beta organization endpoints, this is done with a POST request to the project's tags path:

```
POST /v1/organizations/apps/projects/{claude_project_id}/tags
```

The name of this merging operation is Update Project Tags.